**Choosing repositories and files for an organization rule**

An organization-wide Claude Approvals rule has to say which repositories it reaches. To hit all files everywhere, write `"org:**"`. To leave the `sandbox` repository out of that rule, add `"!org:sandbox/**"`. For `.claude` folders at any depth in all repositories, use `"org:**/.claude/**"`, and for the top-level `src` folder in repositories named `web-` plus anything, use `"org:web-*/src/**"`. A plain pattern like `"src/**"` matches only inside the config repository itself. Reaching other repositories takes the `org:` prefix.